`anthropic_rbac_group` is a resource in the Anthropic Terraform provider, the provider whose only official source address is `anthropics/anthropic`. The resource manages an RBAC (role-based access control) Group as code, declared in a Terraform configuration. The provider as a whole manages an Anthropic organization and Claude Managed Agents resources. It is in public beta, and Anthropic warns that continued development may bring breaking changes that require configuration updates.